`updated_at` on the `BetaClaudeCodeRBACGroupDefaultManagedSettings` object records when an organization's default Claude Code managed settings last changed. It is a date-time string in RFC 3339 format, or `null` if no default settings are set. The object comes from the Claude Code Managed Settings API, a beta for Claude Enterprise organizations only.

```json
"updated_at": "2019-12-27T18:11:19.117Z"
```